A 400 response reading `messages.4.output_config: Extra inputs are not permitted` from InvokeModel on Amazon Bedrock (`bedrock-runtime`) points at the `system` message at index 4 of `messages`. That message set `output_config.effort` to adjust Claude's effort partway through the conversation. Two things are worth checking: whether the request sent the `mid-conversation-output-config-2026-07-01` beta, and whether the chosen model supports the feature on this endpoint. Both are required by per-message effort, which is in beta.